`group.actor` names the identity that usage is attributed to when you send `group_by[]=actor` to the Claude API's beta endpoint `GET /v1/organizations/analytics/usage`. It resolves in a fixed order: the user if one is attributed, then the service account, then the federated (cloud-platform) identity, and finally the API key. The field is null when no identity is attributable. It is also null for the usage of users and federated identities when the reader is a member who can see only some workspaces. Distinct identities that the server cannot render read null too, each in a row of its own.